**What `aia-generation` produces**

The `aia-generation` skill, part of the ai-governance-legal plugin in Anthropic's anthropics/claude-for-legal repository, ends its AI impact assessment with three deliverables. The first is the assessment document itself. The second is a list of conditions. The third is a set of handoff flags, which point to a privacy PIA (privacy impact assessment) and to vendor review if those are needed.